Some zeros in Anthropic's elapsed-time scores for Claude Opus 5.5 belong to attempts that were halted. Between 3% and 4% of the attempts on Humanity's Last Exam in each configuration ended this way, as did three attempts in each configuration on DRACO, which all fell on the same research task. Removing them from the results leaves every finding intact. What halted them was a production safety classifier, enabled in all the Claude API configurations tested.